**Aliases, jump hosts and wildcards for SSH in Claude Desktop on 3P**

An alias from `~/.ssh/config` is the wrong thing to list when allowing an SSH host for Code in Claude Desktop on 3P (third-party). The `HostName` behind the alias belongs on the list, along with any jump hosts. Plain hostnames and wildcards both work, and `*.corp.example.com` covers the bare `corp.example.com` as well. Taking a host off the list closes its sessions and terminals in a matter of minutes. The list in question is the managed key `sshHostAllowlist`.